**Strong planning while keeping the cheapest main model**

A Claude Code user who wants better planning than Haiku alone, but doesn't want to pay for Sonnet or Opus as the main model, has a setup whose cost falls between those options. Haiku stays as the main model, and Opus is consulted for guidance when Claude decides to call it:

```
/advisor opus
```

With Haiku 5.5 (v2.1.293 or later) the Opus version has to be 4.7 or later, a condition that Haiku 4.5 doesn't carry. This is the Haiku main plus Opus advisor pairing, part of the deprecated advisor tool.